**Q: Doesn't `subscriptions/listen` break MCP's stateless model? It stays open and keeps pushing messages, which looks like connection state to me.**

It fits the model. In the Model Context Protocol (MCP) specification 2026-07-28, long-lived requests like `subscriptions/listen` remain request/response. The client sends a request, and the response is an open stream of notifications, which are one-way messages that the receiver MUST NOT respond to.

The state of such a request is scoped to the request itself, not to the connection underneath. A subscription therefore doesn't turn the connection into a session. Clients may still interleave unrelated requests on the same transport, and the server still processes each of those independently.